**Questions and Answers: The DrugBank Plugin for Claude**

**What is it?**
It is a Claude marketplace plugin that brings DrugBank's Biopharma OS into Claude. DrugBank's own one-line description reads "decision-ready biopharma intelligence for drug, target, and pipeline evaluation."

**Can anyone use it?**
Only users with an active Biopharma OS account can, since the account is required.

**Do current customers have to buy something extra?**
They do not. Existing Biopharma OS customers connect directly, with no additional purchase.

**How does it help with following clinical pipelines?**
The plugin queries trials along four attributes: phase, sponsor, recruitment status and intervention. A user could, for example, ask Claude for one sponsor's trials in a given phase, or narrow a set of trials by recruitment status.

**Is trial tracking confined to certain diseases?**
According to DrugBank's listing, trials can be queried across any therapeutic area.

**Which tools mention monitors?**
Three tools in the plugin's list have the word in their names: `create_monitor`, `monitor_block` and `list_monitors`. The list then ends with `pending_changes` and `adopt_fetch`. These five are listed by name, with no description of their behavior.

**Are those the only tools?**
No. They follow the read-only query tools, such as `run_query`, and the tools that handle DrugBank projects and the data and note blocks that projects contain.